**Q: I assumed the SingleStore plugin for Claude Code was nothing more than a database connector. Is that all it ships with?**

No, it includes more. Besides a connector to `mcp.singlestore.com`, SingleStore's official plugin has three skills, which are bundles of guidance for particular kinds of request, and four slash commands, which you type with a leading slash.

The skills are `singlestore-cloud-deploy`, `singlestore-integrations` and `singlestore-knowledge`. They cover cloud deployment, connecting apps and tools, and SingleStore fundamentals and performance, in that order.

The commands are `/singlestore-explore` for schema summaries, `/singlestore-local` for running SingleStore Free in Docker, `/singlestore-query` for read-only SQL from natural language, and `/singlestore-setup` for connecting via the hosted MCP (Model Context Protocol).